**Post-incident review: a workspace left a telemetry destination despite a write deny**

*Summary.* A team on Claude Platform on AWS had a telemetry destination, which exports telemetry from workspaces, with its **Workspaces** option set to **Selected**. An automation role held a broad allow on `aws-external-anthropic` actions, narrowed by a deny on `Create*`, `Update*`, and `Delete*`. A cleanup job under that role removed a production workspace from the destination.

*How it was found.* An engineer called `GET /v1/organizations/telemetry_destinations` to find the destination, `GET /v1/organizations/telemetry_destinations/{id}` to read it, and `GET /v1/organizations/telemetry_destinations/{id}/workspaces` to see its workspaces. Those calls need `ListAccountTelemetryDestinations`, `GetAccountTelemetryDestination`, and `ListAccountTelemetryDestinationWorkspaces` respectively. All three are account-scoped and are granted with `Resource: "*"`.

*Cause.* The job sent `DELETE /v1/organizations/telemetry_destinations/{id}/workspaces/{workspace_id}`. The HTTP method is `DELETE`, but the IAM action is `RemoveTelemetryDestinationWorkspace`, a name that none of the three wildcards match. Its counterpart, `AddTelemetryDestinationWorkspace`, authorizes `POST` on the same path and slips past the wildcards too. These two are the only telemetry destination actions that are not account-scoped. They apply to the workspace named in the route, and only on a **Selected** destination.

*Fix.* The workspace was added back by a principal holding `AddTelemetryDestinationWorkspace`. The automation role's deny now names all six actions that together block every write route under `/v1/organizations/telemetry_destinations`:

- `CreateAccountTelemetryDestination`
- `UpdateAccountTelemetryDestination`
- `DeleteAccountTelemetryDestination`
- `TestAccountTelemetryDestination`
- `AddTelemetryDestinationWorkspace`
- `RemoveTelemetryDestinationWorkspace`